**Two things I want from the Console: failure counts per tool, and context size per thread. Available?**

Each has a tab in the Inspector, the side panel of the Claude Console session viewer for Claude Managed Agents (beta). **Tools** lists the tools the session's agents are configured with, alongside call counts, failures, and median duration. Select a tool to see its calls, then jump to one of them in the transcript. **Threads** lists every thread with its status, context size, and cost. Selecting a thread brings up details such as the agent, the model, context usage, and cost. You need to be a Developer or Admin to open the viewer.